A subagent's tool call in Claude Managed Agents can be closed by the server while the session stream shows nothing beyond the status of that subagent's thread. The TypeScript reference loop for this beta API therefore removes calls by thread, matching each call's `session_thread_id` against the status event. A thread that goes idle with `stop_reason.type` equal to `requires_action` keeps its calls. Removal happens on `session.thread_status_idle` with any other stop reason and on `session.thread_status_terminated`.

```typescript
for (const call of calls.values()) {
  if (call.session_thread_id === event.session_thread_id) calls.delete(call.id);
}
```